**Porting an upload command to Microsoft Foundry**

Claire develops software for a manufacturing firm that uses Claude through Microsoft Foundry. She is adapting a script that uploaded revised skill files to the direct Claude API. She has changed the hostname and left the `Authorization: Bearer` line as it was.

That line needs to change as well. On Microsoft Foundry, the beta Create Skill Version request passes the key in an `api-key` header instead of `Authorization: Bearer`. The host starts with the Foundry resource, and the path begins with `/anthropic`:

```bash
curl https://$ANTHROPIC_FOUNDRY_RESOURCE.services.ai.azure.com/anthropic/v1/skills/$SKILL_ID/versions \
    -H 'Content-Type: multipart/form-data' \
    -H 'anthropic-version: 2026-10-21' \
    -H "api-key: $ANTHROPIC_FOUNDRY_API_KEY" \
    -F 'files[]=@/path/to/file'
```

The remainder of Claire's script carries over: multipart form-data, `anthropic-version: 2026-10-21` and files in `files[]`. All files must be in the same top-level directory and include SKILL.md at its root.